`/reload-plugins` is a Claude Code session command that applies pending plugin changes while the session keeps running, so no restart is needed. A change counts as pending when a plugin was installed, updated, enabled, disabled, or edited on disk after the session began. The command is typed inside a session, and its only flag is the optional `--force`:

```text
/reload-plugins [--force]
```